**Q: I'm streaming from the Claude API with server-side fallback, and when a second model takes over mid-response, the first model's text seems to be counted in two places. Is this a usage bug?**

It isn't a bug. Server-side fallback is the beta feature that retries a refused request on another model, and in a stream, whatever text the first model wrote is counted two times. It appears once among the first model's output tokens and once more among the fallback model's input tokens.

You can see each side in `usage.iterations`, the per-attempt record: look at `output_tokens` on the first model's entry and `input_tokens` on the fallback model's entry. An attempt that declines partway through its output is billed, and each attempt uses the prices of the model that ran it.